The forum call is the regular meeting of the Security Interest Group of the Model Context Protocol (MCP). It takes place once a month and runs for 45 minutes. The call has two purposes. Participants triage the topics listed on the published agenda and route each one to the group that owns it, and they scope proposals for Working Groups (WGs). This fits the group's wider role as the first stop for MCP-specific security topics.